Scoops, news and intent signals each have a search tool of their own that can be used from Claude: `search_scoops` for the first, `search_news` for the second and `search_intent_signals` for the third. Two further tools, `lookup` and `submit_feedback`, sit beside them in the tool list. The product that includes all five is ZoomInfo's connector in the Claude marketplace.